Two colleagues at a logistics firm compare Slack screenshots. Ben got "Claude is having trouble starting sessions right now. Try again in a minute." Noor got "You don't have permission to start a session here." They assume it is one outage and plan to wait it out together.

Claude Tag posts both messages before any work begins, but the causes differ. Ben's message means the service that runs sessions is briefly unavailable, so retrying is the fix: he mentions Claude again a minute later. Noor's message means a permission check refused to start the session. When Claude knows which check failed, the message names it, so Noor should read the full text and pass any named check along to her admin. Both are specific messages that Claude posts in place of the catch-all "Something went wrong starting a session" when it can name the cause.